**Am I right that Anthropic's binder-gauntlet skill doesn't go online or call a model of its own?**

Yes. Its compatibility note describes it as a method-only skill with no network access and no model calls. The sequence checks in Part B, the developability profile, run with a bundled python3 script that needs only the standard library. The structure-based checks rely on whatever the session already has: its structure predictors and its python structure libraries, with biopython, freesasa and DSSP named as examples. What binder-gauntlet can do on the structural side therefore depends on the tools installed in the environment where it runs.